For recurring work, the chain-seams guide of Anthropic's Small Business plugin gives Claude two paths. Where the runtime provides real scheduled tasks, Claude creates one and confirms what it will do and when, as in "Set. Monday 7am, and it will land in this chat." Where the runtime does not, Claude says so plainly and offers a recurring calendar block that reminds the owner to run the task.